Amara runs the backend for a language-learning app. Her team owns a few of the company's Anthropic workspaces, and she only cares about the trace endpoints that apply to those, not the ones other teams set up for themselves.

The `workspace_ids` argument does this filtering. It belongs to the `anthropic_telemetry_destinations` data source in the Anthropic Terraform provider, which lists telemetry destinations, the endpoints that receive traces. With `workspace_ids` set, only destinations that cover at least one of the given workspaces are returned. Workspace IDs have the form `wrkspc_...`.

```hcl
data "anthropic_telemetry_destinations" "team" {
  workspace_ids = ["wrkspc_..."]
}
```

The list can hold at most 100 IDs, which are sent as `workspace_ids[]`. An empty list matches nothing, so if Amara builds the list from a variable that turns out empty, she gets no destinations rather than all of them.